# Decision guide: where to put a Claude Code hook

The place where a hook is defined fixes its scope and whether others can receive it. Start from who needs the hook.

- **Only you, in all your projects:** use `~/.claude/settings.json`. It is local to your machine and isn't shareable.
- **Everyone on one project:** use `.claude/settings.json`, which can be committed to the repo.
- **Only you, in one project:** use `.claude/settings.local.json`. It isn't shareable, and it is gitignored when Claude Code saves a setting to it.
- **The whole organization:** use managed policy settings, which administrators control.

A hook can also travel with an extension, and all three of these options are shareable:

- **A plugin** (a package of extensions shared across projects) bundles hooks in `hooks/hooks.json`. They apply when the plugin is enabled.
- **A skill** defines hooks in the frontmatter of its skill file.
- **A subagent** defines hooks in the frontmatter of its subagent file, and they apply while that subagent is running.

After choosing, confirm the result with `/hooks`, which shows your configured hooks grouped by event. Direct edits to settings files during a session are normally detected automatically by the file watcher.

Location also matters when switching hooks off. The setting is:

```json
{ "disableAllHooks": true }
```

Claude Code reads whichever value survives settings precedence, so the settings file of a project can override the value that you set. Hooks placed in managed settings are unaffected by your setting and keep running unless `disableAllHooks` is set in managed settings as well.